The Affinity plugin for Claude includes three tools for meetings and transcripts: `get_meetings`, `get_meetings_for_entity` and `get_transcript_fragments`. It also includes two entity field tools, `get_entity_fields` and `get_entity_field_values`. All five names carry the `get_` prefix and appear among the 24 tools on the plugin's Claude marketplace listing.